**Restricting features for Claude Code traffic routed through a gateway**

An administrator who routes Claude Code through an LLM gateway and wants to limit what those sessions can do has managed settings keys available, placed in the managed settings file that is delivered to developer machines. Locking features down this way is a partial measure. Some of the changes that the HIPAA configuration makes have no matching key, and no combination of keys changes a session's eligibility. Going through a gateway is what rules a Claude Code session out of the HIPAA configuration.